`text_delta` identifies the deltas to print when showing a Claude API stream live in the Python SDK. With server-side fallback, the beta that retries a refused request on another model, the loop prints `delta.text` from `content_block_delta` events. On `message_delta` it reports the stop reason and `model`, a variable set at `message_start` and updated at each `fallback` block.

```python
case "content_block_delta":
    delta = event.delta
    if delta.type == "text_delta":
        print(delta.text, end="", flush=True)
case "message_delta":
    print(f"\n{model} {event.delta.stop_reason}")
```

A printed stop reason of `refusal` means that no model answered and the text is to be discarded.